Someone who can read organization webhook endpoints on the Claude API (a beta feature) may still be unable to change them. Listing or getting endpoints is open to accounts with the `developer` role as well as `admin`, whereas replacing a signing secret and creating, updating or deleting endpoints are reserved for `admin`. This check on organization role applies when the credential is a personal key, a service account key, or any `org:admin` token other than one scoped to a non-default workspace.